**When a background session loses its terminal host process**

A Claude Code background session has a terminal host process, and that process can die. Claude Code describes the event in one of two ways. You may read `This session's terminal host process died`, which states the failure. Or you may read `terminal host process died — press Enter to restart`, which adds that the Enter key triggers a restart. Both messages belong to Claude Code's background session errors.